**A backdrop animated, then froze, and nothing animates now**

If a shader ran in the Claude Desktop Code tab and then stopped, and backdrops now display just their still `Svg` picture, the app may have shut a shader down. It does so for two reasons: flashing and running too slowly. Limit big brightness or color swings to fewer than three per second, or cut down the work a slow shader does. An edit alone may not bring the animation back, because after such a stop, whichever Claude Code mod caused it, the app holds off on every shader for as long as five minutes. Let five minutes pass, then open a new session.